**Newbie question: `invalid_request` and `unauthorized_client` both look like "your app messed up" in Claude Platform OAuth. How do they differ?**

One is about the request and the other is about the app's setup. In this beta service, the pushed authorization request (PAR) and token endpoints return `invalid_request` when a required parameter is missing or invalid. Examples are a missing `state`, a missing PKCE challenge, or a `user_profile_id` that isn't an active user profile in your organization.

Those endpoints return `unauthorized_client` when your app isn't set up for the request. That error uses up no authorization code and revokes no refresh token. The revocation endpoint can return `unauthorized_client` too, and in that case you contact Anthropic support or your Anthropic account team if you have one.